Who has to act? A developer on a construction-estimating tool gets an error about Human Review while saving a Claude workspace with the company's own Amazon S3 bucket, and doesn't know whom to message.

Enterprise Frontier Safeguards (EFS, beta) needs Anthropic Human Review off, and turning it off takes Anthropic's approval for the organization. If that approval is missing, the person to ask is an Organization Admin, who accepts the terms. Should the terms not be offered, the request goes to the Anthropic account team.

The organization's policy also must not require Anthropic Human Review, and an admin can change a policy that does. Suppose that the approval is in place and the policy is permissive. The developer then reloads the Claude Console page and saves the workspace again. If the Human Review error returns after that, the Anthropic account team is the next contact.